`instructions` and `model` share one rule under Claude Tag read-only mode, which makes claude.ai and Slack refuse certain manual changes. An edit to either setting is accepted only when it is made in Slack and applies to a group direct message. Both conditions must hold, and every other manual edit of these two Claude Tag settings is refused, including one by an organization owner. The mode belongs with the Claude Tag API, a beta limited to Claude Enterprise organizations.